# The Plugins Resource in the Anthropic Go SDK

An organization's plugins are managed in the Anthropic Go SDK (anthropic-sdk-go) through `client.Organization.Plugins`. The resource offers five methods, `New`, `Get`, `Update`, `List` and `Delete`, and three nested resources, `Versions`, `InstallationSettings` and `Shares`. Every method takes a `context.Context` first and returns an `error` as its second value.

The five top-level methods use two paths. The collection path, /v1/organizations/plugins, serves `New` and `List`. The item path, /v1/organizations/plugins/{plugin_id}, serves `Get`, `Update` and `Delete`, each of which takes a `pluginID` string.

| Method | Arguments after `ctx` | HTTP | Result |
|---|---|---|---|
| `New` | `body anthropic.OrganizationPluginNewParams` | POST collection | `*anthropic.Plugin` |
| `List` | `query anthropic.OrganizationPluginListParams` | GET collection | `*pagination.PageCursor[anthropic.Plugin]` |
| `Get` | `pluginID string`, `query anthropic.OrganizationPluginGetParams` | GET item | `*anthropic.Plugin` |
| `Update` | `pluginID string`, `body anthropic.OrganizationPluginUpdateParams` | POST item | `*anthropic.Plugin` |
| `Delete` | `pluginID string` | DELETE item | `*anthropic.DeletedPlugin` |

Both writing methods use POST. Creating a plugin and changing one differ in path and params type, and each hands back an `*anthropic.Plugin`.

`Get` and `Delete` address the same URL, yet their signatures are not parallel. Reading a plugin requires an `anthropic.OrganizationPluginGetParams` value as a third argument, whereas deleting one takes no params struct at all. Deletion also has its own result type, `*anthropic.DeletedPlugin`, so a variable declared as `*anthropic.Plugin` cannot hold it.

```go
// client is an SDK client; getQuery is an anthropic.OrganizationPluginGetParams.
plugin, err := client.Organization.Plugins.Get(ctx, pluginID, getQuery)

deleted, err := client.Organization.Plugins.Delete(ctx, pluginID)
```